The region codes `us` and `eu` in the Claude API's beta Google-managed data controls each group several Google endpoints. `us` covers the US multi-region endpoint plus the regional endpoint of every location whose name starts with `us-`. `eu` covers the EU multi-region endpoint plus the regional endpoint of every location whose name starts with `europe-`. A user profile's encryption keys and storage buckets for Claude on Google Cloud's Agent Platform are set per region, and the Google endpoint a request is sent to determines its region.